# Code review: cleanup commands that trip Claude Code's critical-path check

Claude Code inspects `rm` and `rmdir` commands for critical paths, which are protected directories such as the root, home, and working directories. These review comments cover four commands proposed in a session.

```bash
(rm -rf "$DIR"/*)
```

**Comment:** The parentheses change nothing. Claude Code looks inside subshells, brace groups `{ ...; }`, `$(...)` and backtick substitution, and `<(...)` process substitution; it spots the home directory in `(rm -rf ~)`, for instance. An empty `$DIR` makes this a removal from the root. Write `rm -rf "${DIR:?}"/*` so the shell errors on an unset or empty value, or use a literal path. A fully guarded removal runs unprompted in `bypassPermissions` mode unless another critical-path check flags it. The prompt itself names this `rm` and the fix.

```bash
rm -rf "$HOME"/*
```

**Comment:** `$HOME` is normally set, so the rewrite for a glob under it is a literal path. Name the exact path you mean.

```bash
D=$(pwd); rm -rf "${D:?}"
```

**Comment:** The guard doesn't clear this check. `D` comes from a directory-printing substitution and isn't empty. Substitute a literal path.

```bash
find . -name '*.tmp' -exec sh -c "rm -rf \"$1\"/*" _ {} \;
```

**Comment:** Double quotes let the outer shell expand `$1` first, yielding a removal from the filesystem root for every match, and Claude Code treats it as a critical-path removal. The single-quoted `sh -c 'rm -rf "$1"/*' _ {}` binds `$1` to a real value and isn't flagged.

**General note:** If a prompt says `This shell -c script runs rm and could not be checked`, the command still counts as a critical-path removal. Read the script before approving.